The operations director of a furniture maker wants to know which know-how for AI agents already exists and which her company would have to write itself.

Anthropic identifies three major types of Agent Skills, the folders of instructions, scripts and resources that agents load on demand. Foundational skills cover core capabilities everyone needs, such as working with documents, spreadsheets and presentations, and they can be explored in Anthropic's public repository. Partner skills are built by companies such as K-Dense, Browserbase and Notion to make their services agent-accessible. Enterprise skills are proprietary: organizations build them to encode their internal workflows, compliance requirements and institutional knowledge.

For the director, spreadsheet handling falls under the first type and a Notion integration under the second. The way her factory processes a custom order falls under the third, which her own organization would build.